# Which cancel request fits your platform? A guide for Claude Message Batches

Canceling a Message Batch (a set of requests handled by the Claude Message Batches API) is always a POST whose URL ends in `/v1/messages/batches/$MESSAGE_BATCH_ID/cancel`. The host and the authentication depend on where you use Claude.

**If you call the Claude API directly**, use `api.anthropic.com` with your API key as a bearer token, and send no body:

```bash
curl https://api.anthropic.com/v1/messages/batches/$MESSAGE_BATCH_ID/cancel \
    -X POST \
    -H 'Content-Length: 0' \
    -H 'anthropic-version: 2026-10-21' \
    -H "Authorization: Bearer $ANTHROPIC_API_KEY"
```

**If you use Claude Platform on AWS**, the region is part of the hostname, the request is signed with SigV4 using AWS credentials, and the workspace ID goes in a header:

```bash
curl https://aws-external-anthropic.$AWS_REGION.api.aws/v1/messages/batches/$MESSAGE_BATCH_ID/cancel \
    -X POST \
    -H 'anthropic-version: 2026-10-21' \
    --aws-sigv4 "aws:amz:$AWS_REGION:aws-external-anthropic" \
    --user "$AWS_ACCESS_KEY_ID:$AWS_SECRET_ACCESS_KEY" \
    -H "x-amz-security-token: $AWS_SESSION_TOKEN" \
    -H "anthropic-workspace-id: $ANTHROPIC_AWS_WORKSPACE_ID"
```

**If you use Google Cloud (Anthropic managed)**, the project and workspace ID sit in the URL path, and the bearer token comes from `gcloud`:

```bash
curl https://claude.googleapis.com/v1/projects/$ANTHROPIC_GOOGLE_CLOUD_PROJECT/locations/global/workspaces/$ANTHROPIC_GOOGLE_CLOUD_WORKSPACE_ID/invoke/v1/messages/batches/$MESSAGE_BATCH_ID/cancel \
    -X POST \
    -H 'Content-Length: 0' \
    -H 'anthropic-version: 2026-10-21' \
    -H "Authorization: Bearer $(gcloud auth application-default print-access-token)"
```

| Platform | Credential | Where the workspace ID appears |
|---|---|---|
| Claude API | API key as bearer token | Not in this command |
| Claude Platform on AWS | SigV4 signature and session token | `anthropic-workspace-id` header |
| Google Cloud (Anthropic managed) | `gcloud` access token | URL path |

The cancel endpoint defines both `anthropic-version` and `anthropic-workspace-id` as optional headers that take string values. All three commands send `anthropic-version`, and only the AWS command sends `anthropic-workspace-id`.